Exam season has a graduate student leaning heavily on his Pro plan, and he watches his allowance closely. He has had Claude build a small panel for his phone's main screen and asks himself whether its questions to Claude come free or draw from the same allowance as his chats.

They draw from his allowance. The Claude changelog entry of December 14, 2026, on Home Screen widgets says: "Asking Claude counts toward your usage limits, then uses credits if they're on." The order is fixed: requests from the widget count against his usage limits first, and credits are used after that only if he has credits turned on. This matters because, once he allows access, a widget can ask Claude even when the Claude app is closed, so the usage is not tied to his opening the app. The widgets are in beta on Pro, Max, and Ultra plans.